**Can I stop people in my company from opening our Claude organization on their phones?**

Yes, if you are an Owner on a Claude Team or Enterprise plan. Owners on those plans can control whether members reach their organization from the Claude mobile apps, either by restricting that access or by blocking it. The control is the Mobile app restriction menu in Organization settings. Its scope is the mobile apps, so it does not cut off phones entirely: Claude on the web still works in a phone's browser, because the setting doesn't affect it.